`format=full` is a query parameter on the Google Cloud metadata server's identity token request that makes the token include the `email` claim, the readable service account address. It matters for Workload Identity Federation with the Claude API, because a missing `email` claim is the most common Google Cloud-side cause of a failed token exchange. Add it next to the audience:

```text
GET http://metadata.google.internal/computeMetadata/v1/instance/service-accounts/default/identity?audience=https://api.anthropic.com&format=full
Metadata-Flavor: Google
```